`Proxy program not found` is a Claude Desktop SSH error about the program named in a host's `ProxyCommand`. It can also be worded `Install <host>’s proxy program, or fix its path`. On macOS and Linux there are two fixes. You can write the program's full path in the `ProxyCommand`, or you can export a `PATH` that includes the folder holding the program.